The system card for Claude Opus 5 records the safety evaluations of the model together with the deployment decisions made for it. Anthropic hosts the document on anthropic.com, at https://www.anthropic.com/claude-opus-5-system-card. This card is specific to Claude Opus 5, the model released on July 24, 2026 with the Claude API model ID `claude-opus-5`, which is now a legacy model while Claude Opus 5.6 is the current Opus model.